Diego's event-planning service already sends four simultaneous requests to Claude, each assessing one candidate venue for a client's conference. He currently pastes the four write-ups into an email and leaves the client to work out which venue wins.

What his setup lacks is the aggregator, the last step of a parallelization workflow (a pattern that splits a task into sub-tasks, runs them in parallel, and combines the results). The aggregator is a final request to Claude, made once all the individual results have been received. Diego's code waits until all four venue analyses have come back, puts them into one new request, and asks Claude to compare them and make a final recommendation. The client then receives a single suggested venue based on the specialized analyses.